**Seeing whether Claude can adapt an explanation to different audiences**

One request can reveal how well an explanation changes with its audience. A teacher takes a subject they know thoroughly and asks Claude for a single reply containing three versions, aimed at a 2nd grader, a 7th grader and a new teacher. The teacher checks whether each shift in audience worked, then presses further on the hardest-to-explain piece of the subject. This is the versatility test from "Testing the edges," an exercise in Claude Academy's course AI Fluency for K-12 Educators.